Inés, a technical writer, notices that her Claude Code plugin repeats the same check on the same file many times within a few minutes, and she wants recent answers reused.

The caching pattern in the plugin-dev toolkit's "Advanced Hook Use Cases" reference (hook-development skill) has the hook script store each result under a name derived from the file path:

```bash
#!/bin/bash
input=$(cat)
file_path=$(echo "$input" | jq -r '.tool_input.file_path')
cache_key=$(echo -n "$file_path" | md5sum | cut -d' ' -f1)
cache_file="/tmp/hook-cache-$cache_key"

# Check cache
if [ -f "$cache_file" ]; then
  cache_age=$(($(date +%s) - $(stat -f%m "$cache_file" 2>/dev/null || stat -c%Y "$cache_file")))
  if [ "$cache_age" -lt 300 ]; then  # 5 minute cache
    cat "$cache_file"
    exit 0
  fi
fi

# Perform validation
result='{"decision": "approve"}'

# Cache result
echo "$result" > "$cache_file"
echo "$result"
```

`md5sum` hashes the path into the key. The age calculation tries `stat -f%m` and falls back to `stat -c%Y`. A cache file younger than 300 seconds (5 minutes) is printed and the hook exits 0. Otherwise the hook validates, writes a result such as `{"decision": "approve"}` to the cache and prints it.